**Annotated reference: fields.json in the pdf skill**

For PDF forms without fillable fields, the pdf skill's FORMS.md (anthropics/skills repository) has Claude describe every entry in a file named fields.json. A shortened sample in PDF coordinates:

```json
{
  "pages": [
    {"page_number": 1, "pdf_width": 612, "pdf_height": 792}
  ],
  "form_fields": [
    {
      "page_number": 1,
      "description": "US Citizen Yes checkbox",
      "field_label": "Yes",
      "label_bounding_box": [260, 200, 280, 210],
      "entry_bounding_box": [285, 197, 292, 205],
      "entry_text": {"text": "X"}
    }
  ]
}
```

**`pages`** gives each page's `page_number` and its dimensions. The dimension keys also declare the coordinate system. With `pdf_width` and `pdf_height`, the boxes are PDF coordinates taken directly from form_structure.json, the output of structure extraction (Approach A). With `image_width` and `image_height`, they are refined pixel coordinates from zoom analysis of page images (Approach B).

**`form_fields`** holds one entry per field, with `page_number`, `description`, `field_label`, `label_bounding_box`, `entry_bounding_box` and `entry_text`. In the sample entries, a checkbox is marked with `{"text": "X"}`, while a text field supplies both a value and a size, as in `{"text": "Smith", "font_size": 10}`.

**Checkbox boxes** under Approach A are not calculated. Claude uses the extracted rectangle as it stands, in the order [checkbox.x0, checkbox.top, checkbox.x1, checkbox.bottom].

**Validation** comes before filling, whichever approach produced the file:

`python scripts/check_bounding_boxes.py fields.json`

The script looks for bounding boxes that intersect and for entry boxes that are too small for the font size. Any errors it reports are to be fixed before the form is filled.